**Should I branch on the HTTP status to tell Claude message thread failures apart?**

Branch on the error code instead. For message threads on the Messages API (beta `message-threads-2026-08-12`), the distinguishing value, such as `thread_not_found` or `thread_unsupported_request`, sits at `error.details.error_code` in the error body. In the Python SDK, catch `anthropic.APIStatusError` and read `e.body`. Some errors carry no such code, so the helper below substitutes `{}` when the body isn't a dict or when `error` or `details` is missing. It then returns `None`, which matches no thread code, and your handler re-raises the error.

```python
def error_code(e: anthropic.APIStatusError) -> object:
    body = e.body if isinstance(e.body, dict) else {}
    return ((body.get("error") or {}).get("details") or {}).get("error_code")
```